**Worked Example: Preparing for a Call with Claude and TwinMind**

Consider a product manager who uses TwinMind, the AI meeting memory app offered in the Claude marketplace under the tagline "AI notes & Memory." By its listing's account, TwinMind captures and transcribes meetings automatically and makes everything searchable and retrievable from Claude. The manager has added the TwinMind connector to Claude and has a call about a product launch coming up.

The manager opens with a question: "What did we decide about the Q4 launch?" Through the connector, Claude can search the manager's meeting notes and summaries, so the reply rests on the manager's real conversations.

Next comes preparation for the call itself. The manager asks Claude to recap the launch decisions and get them ready for the discussion. The connector allows Claude to fetch complete meeting summaries and transcripts, and that full context supports recapping decisions, preparing a user for the next call, and drafting follow-ups. After the call, the manager could use the third of these and request a follow-up draft.

At no point in this scenario does the manager retell the history of the launch. That matches the claim in TwinMind's listing that, unlike reactive AI tools, TwinMind builds a persistent memory of work conversations, which gives Claude the context of what was said, decided and promised without the user re-explaining it.